A logistics company reaches Claude through Amazon Bedrock, and Tomás, a backend engineer there, wants to know how big a shipping-summary prompt is before he asks for an actual reply. Claude's beta token-counting endpoint fits, because it measures a Message without creating it. On Amazon Bedrock the request is a POST to `https://bedrock-mantle.$AWS_REGION.api.aws/anthropic/v1/messages/count_tokens`. The host starts with `bedrock-mantle`, the region comes next, and the path includes `/anthropic` before `/v1`.

```bash
curl https://bedrock-mantle.$AWS_REGION.api.aws/anthropic/v1/messages/count_tokens \
    -H 'Content-Type: application/json' \
    -H 'anthropic-version: 2026-10-21' \
    --aws-sigv4 "aws:amz:$AWS_REGION:bedrock-mantle" \
    --user "$AWS_ACCESS_KEY_ID:$AWS_SECRET_ACCESS_KEY" \
    -H "x-amz-security-token: $AWS_SESSION_TOKEN" \
    -d '{"model": "anthropic.claude-opus-5-5",
         "messages": [{"role": "user", "content": "Summarize shipment 42"}]}'
```

Tomás then reads the total from `input_tokens` in the response.